**`"type": "base64"`: the inline PDF source in the Messages API**

Of the three source kinds that a `document` content block accepts in the Claude Messages API, `base64` is the one that carries the file itself. It takes `media_type`, set to `application/pdf`, and `data`, which holds the base64-encoded PDF as a string. Since the document rides in the request body, it counts toward the maximum request size: 128 MB on the first-party Claude API, with limits that vary by platform. In Python, where `pdf_data` is the encoded string, the block looks like this:

```python
{
    "type": "document",
    "source": {
        "type": "base64",
        "media_type": "application/pdf",
        "data": pdf_data,
    },
}
```